Lena's server lets AI assistants look up shipments through a courier's API. Her first draft takes the credential that arrives from the assistant and forwards it unchanged to the courier, since that avoids managing a second one.

Forwarding it is token passthrough, and the Model Context Protocol (MCP) authorization specification (2026-07-28) forbids it: an MCP server MUST NOT pass through the token it received from the MCP client. When an MCP server makes requests to upstream APIs, meaning services it calls in turn, it may act as an OAuth client to them. The access token used there is a separate token, issued by the upstream authorization server. Lena's design ends up with two tokens: the inbound one, which her server validates as issued for itself, and another from the courier's authorization server for the shipment lookups.